**After the Claude Enterprise Plugins API confirms a delete, is there a lag during which I can still download the files or members can still use the plugin?**

There is none. Once `DELETE /v1/organizations/plugins/{plugin_id}` returns, the plugin, all its versions and their files are gone from every read, and members are no longer served it. Download anything you need first.

The Python SDK call is `client.organization.plugins.delete(plugin_id)`, with the `write:plugins` scope. It returns:

```json
{
  "type": "plugin_deleted",
  "plugin_id": "plugin_01Hq3vX8kZcN2mB7pR4tY9wL",
  "id": "plugin_01Hq3vX8kZcN2mB7pR4tY9wL"
}
```

Deletion is irreversible, and it cannot target a single version. A plugin in a marketplace synchronized from Git returns `400`. Remove that one from the repository, or remove the marketplace in claude.ai.